One client of a boutique firm insists on terms that differ from the firm's usual positions, and the supervising lawyer doesn't want those exceptions applied to anyone else's contracts. The commercial-legal plugin in anthropics/claude-for-legal gives them a home in `matter.md`, the per-matter file written by its matter-workspace skill. The heading "Matter-specific overrides" is for any deviation from the practice-level playbook that applies to this matter and only this matter.

The template illustrates the idea with three examples, on the LoL cap, on tone toward the counterparty and on governing law:

```markdown
- [e.g., "LoL cap: client requires 24 months, not house standard 12."]
- [e.g., "Tone: relationship-preserving — counterparty is a strategic partner."]
- [e.g., "Governing law: must be English law, not Delaware."]
```

These lines are illustrations only. The lawyer states the client's actual deviations during the intake interview that `/commercial-legal:matter-workspace new <slug>` runs.